**Surely `rate_limit_error` has one meaning: too many requests. Why does my colleague say otherwise?**

Your colleague is right. The Claude API uses HTTP 429 `rate_limit_error` for several situations:

- Your organization hit a rate limit.
- Your organization reached the monthly spend cap of its usage tier.
- A spend limit on the Claude Code workspace was reached.
- Usage rose sharply and ran into ramp limits, which can happen even while you're below your rate limits.

A 429 can also carry the error code `schema_compilation_rate_limit_exceeded`, which concerns time spent compiling JSON output schemas. In code, check the error code to separate the tier spend cap from a rate limit, since a spend-cap 429 keeps failing until access resumes.